A Messages API request that pointed Claude at an online PDF worked earlier and now fails, though the code is unchanged. One possible cause is that an admin of the organization turned off PDFs by URL in the Claude Console. The fix is to switch the `document` block to a different source, either base64 data or a Files API `file_id`. This cause can be confirmed from the failed request's error code, which reads `organization_media_urls_disabled`.